**Q: I'm moving an app to Zoom Video SDK 1.8 or later, and right now it only calls `startVideo()`. What has to change for video rendering?**

Add a second call. According to the SDK Upgrade Guide in the partner-built Zoom plugin, from Anthropic's knowledge-work-plugins repository, video rendering in Video SDK 1.8+ is a two-step process. You await `stream.startVideo()` first and then await `stream.renderVideo()`:

```javascript
// Video rendering is now two-step
await stream.startVideo();
await stream.renderVideo(
  document.querySelector('#video-canvas'),
  myUserId,
  1280, 720, 0, 0, 3  // width, height, x, y, quality
);
```

`renderVideo()` takes the canvas element, the user ID, and then five numbers. In the example, width is 1280, height is 720, x and y are both 0, and quality is 3.